Marisol runs adoptions at an animal shelter. Her application PDF has no typeable fields, and when Claude scans its layout, the round yes/no bubbles and a pale grey line near the bottom are absent from the results. She wonders whether something broke.

This is a known limit, described in FORMS.md of the pdf skill in the anthropics/skills GitHub repository. For forms without fillable fields, Claude runs a structure extraction script that records labels, lines and checkboxes with their coordinates:

```
python scripts/extract_form_structure.py <input.pdf> form_structure.json
```

FORMS.md warns that this extraction may not detect every form element. It names three common cases: circular checkboxes, because only square rectangles are detected as checkboxes; complex graphics, such as decorative elements or non-standard form controls; and faded or light-colored elements, which may not be extracted.